**Update External Key (Anthropic beta Organization API)**

Update External Key applies a partial update to an external key config in Anthropic's beta Organization API. Any field that the request leaves out keeps its current value. The endpoint uses `POST` and takes the config's ID in the path:

```
POST /v1/organizations/external_keys/{external_key_id}
```